**Steering Claude Opus 5 for demanding work**

For capability-critical work on Claude Opus 5, the setting to choose is `max`. It sits at the top of a five-step ladder, with `xhigh`, `high`, `medium`, and `low` below it, and Claude Opus 5 accepts every step. These values are levels of effort, the main control a developer uses to steer this model.